`make apply ANT_FLAGS=--yes` creates the Managed Agents resources for the `openshell-policy/` demo in anthropics/claude-quickstarts:

```
make apply ANT_FLAGS=--yes
```

It names only `agents` and `environments`, then maps the worker environment to the `hello` profile. A plain `ant apply .` is avoided, since it would treat the skill files under `sandbox/` as skill resources. The `--yes` flag answers a prompt that Claude, working without a terminal, cannot. The user then mints the environment key in the Console and puts it in `openshell-policy/.env`; the demos' CLAUDE.md runbook tells Claude never to echo that key.